**`coworkEgressAllowedHosts` and Code-tab previews**

`coworkEgressAllowedHosts` is a list of allowed hosts in third-party deployments of Claude Desktop. Version v6.6395.0 (2026-11-17) made Code-tab preview pages follow it while `builtinBrowserEnabled` is off, which is that setting's default. With any list other than `*`, even an empty one, content from unlisted hosts stops loading and a notice says so. Loopback addresses always load. Leaving the list unset changes nothing.